**`invalid_target_model` and the `wrong_` reasons**

`invalid_target_model` is a `reason` that fallback credit (beta) on Claude Platform reports in `usage.fallback_credit` when the retry's model isn't a permitted fallback model for that refusal. The remedy is to switch to a permitted model. `wrong_organization`, `wrong_workspace` and `wrong_platform` share one meaning: the credit token was issued somewhere other than where the retry was sent. Send the retry from the place that received the refusal. Either correction must happen inside the token's 5-minute lifetime.